`session not reviewed` is one of four server log strings that name the sessions a risk detection check missed on a self-hosted Claude Managed Agents server. The others are `call failed`, `no usable reply`, and `session left out`. Search for all four. The risk detection page can't identify those sessions, since it shows only a count, such as **Last checked 6 of 9 sessions**.